**Channel flags missing from `claude --help`**

Running `claude --help` shows no entry for `--channels` or for `--dangerously-load-development-channels`, which can make the flags look unsupported. They do function in Claude Code. The first opts a channel into a session so an MCP server can push events into it, and the second loads a channel you're building for testing. Feedback may lead to changes in the `--channels` syntax and in the protocol contract. The flags stay out of the help output for as long as channels are a research preview feature.